Before handing a list of addresses to Claude, a cautious controller asks a colleague whether she will get to look things over before anything is written to Tres Finance, or whether the wallets are created the moment she shares the file.

She gets a review first. The tres-wallets-upload skill in the TRES Finance plugin for Claude Code guides Claude through a set flow. Claude begins with wallet type selection, then collects the input and validates it. Next comes a preview in an editable HTML table. If she is adding exchange accounts, Claude collects exchange credentials after the preview; for on-chain wallets that stage does not apply. Claude then asks for her confirmation, and the final stage is batch creation through the TRES MCP API. Validation, the editable preview and her approval all come ahead of creation.